# Worked example: following one Smart Reports delegate

Dana is an organization member who has been made a Smart Reports delegate, meaning that she may run reports on a limited scope. A Smart Report is an aggregate look at the organization's usage over a date range, and it may be restricted to directory groups, a directory attribute's values, or product surfaces. Here is how her time in that role appears in the Compliance API's feed, `GET /v1/compliance/activities`.

1. An organization admin lets Dana report on two directory groups. The feed shows `claude_insights_resource_access_updated`. A delegated scope can be a set of directory groups or a set of values of one directory attribute.
2. Dana runs a report for last month, which yields `claude_insights_report_triggered`. An admin starting a report would produce the same type.
3. She retitles the report: `claude_insights_report_renamed`.
4. She lets a colleague open it by link. This is `claude_insights_report_sharing_updated`, which also covers whether recipients may open the rendering that attributes findings to individual members.
5. The colleague rates the report and writes a comment. `claude_insights_report_feedback_submitted` identifies the report that was rated, and it leaves out both the ratings and the comment.
6. The report, archived earlier, is restored by Dana to the default report list: `claude_insights_report_unarchived`.
7. Dana leaves the organization. A second `claude_insights_resource_access_updated` appears, and this time the actor is Smart Reports itself, a system actor, revoking her scope.

An organization admin could have performed steps 3, 4 and 6 in Dana's place, and could have revoked her scope at any earlier point.